When a member added a Connector (a remote MCP server) or last changed its settings, the Claude API's List Connectors endpoint identifies that person by user ID, name and email address. In the example response of `GET /v1/organizations/connectors`, `created_by` and `updated_by` share this shape:

```json
"created_by": {
  "email_address": "email_address",
  "name": "name",
  "type": "user_actor",
  "user_id": "user_id"
}
```

The marker for a member is `type` set to `user_actor`. After the person leaves or deletes their account, the name and email become null. Only Claude Enterprise organizations have this beta; Claude Console organizations and those with HIPAA readiness enabled do not.